To find out whether an AnnData object holds the integer counts that scvi-tools requires, look at the largest value with `adata.X.max()` and compare the stored values with their integer casts:

```python
np.allclose(adata.X.data, adata.X.data.astype(int))
```

If the comparison shows normalized data, the troubleshooting guide of the scvi-tools skill in Anthropic's bio-research plugin rebuilds the object from its raw copy, provided `adata.raw` exists and is not None. The recovery line is `adata = adata.raw.to_adata()`.